**Lab notebook: vetting an eval for a research agent with subagents**

*An illustrative log from the setup of a hill-climb, the loop that edits a Claude-powered app and re-runs a fixed eval.*

**Entry 1.** The app has a lead agent that spawns subagents, and they share a notes file. I want to tune the prompt that governs note-taking, and possibly the model and `effort`. Two slices of the eval are available. The criterion is signal per token: the notes must really drive the score, variance must be low with few reps, and the mechanism must be open to inspection.

**Entry 2.** Propagation check. Changed the prompt and confirmed what each subagent received. One subagent still ran with the old text, and nothing reported an error. Any round spent on a knob that fails to propagate this way is a no-op. Fixed it, then repeated the check for model and effort on every subagent.

**Entry 3.** The traces held only the lead agent's turns. Extended capture to include subagent turns.

**Entry 4.** Disabled the notes file and re-ran both slices. Slice A hardly moved, so it isn't measuring note-taking, and tuning that prompt would never show up there. Slice B dropped sharply.

**Entry 5.** Slice B also leaves evidence. I can open the notes that a variant wrote, see them reused, and follow the tool-call trace. That beats a bare score delta, which I could not attribute to a cause and which might not generalize.

**Entry 6.** Slice B's per-rep baseline scores are close together. Climbing on B.